"Scale with service partners" is the part of the Claude Marketplace that offers people rather than software. It brings in certified experts, namely consulting partners and system integrators from the Claude Partner Network. These partners help an organization build its AI strategy, implement Claude successfully and scale its use of Claude. It sits beside the marketplace's plugins and its partner-built agents and products.